Bulk work sent to the Claude Messages API can trigger a ramp limit, which returns a 429 error when token usage on a model rises sharply. One API isn't subject to that cap: the Message Batches API. Its constraints are different and are pooled across every model. They include a requests per minute (RPM) limit to all API endpoints and a maximum on how many batch requests, each one part of a batch, wait in the processing queue at once.